**Testing or organization-only: two ways to keep sign-in closed**

A Sign in with Claude app (beta) doesn't have to be open to every Claude user. The Claude Console offers two restricted arrangements, and they admit people on different grounds.

| | App in testing | Organization-only app |
| --- | --- | --- |
| Who signs in | People on the **Test users** list | Members of your Console organization |
| How you set it up | A new app starts this way; add addresses on the **Settings** tab | Select your organization under **Who can link** on the **Settings** tab and save |
| Review | Publishing for review is the way to open it to any Claude user | None needed to go live; the status reads **Active** |

**Testing suits a small, hand-picked group.** The list stops at 10 people, and the app's creator is already on it. Each entry is compared with the address on the person's Claude account. Upper and lower case are interchangeable, but everything else must be identical: an entry of `sam@example.com` won't admit an account registered as `sam+test@example.com`. An unlisted person is told that the app is in testing, and your app gets `access_denied` if they come back to it.

**Organization-only suits an internal tool.** It goes live with no review, nobody outside the organization can sign in, and members keep signing in while a change is under review.

**Moving from organization-only to public takes planning.** Opening the app later can stop members from signing in until Anthropic approves it. If the app hasn't been approved, the available option is **Test users only**, so add up to 10 members to the list before you save, and then publish.